An office manager at an architecture practice wants a simple page showing which colleagues hold which role in the company's Zoom account. The page never needs to change anything.

The classic Zoom OAuth scope for this is `role:read:admin`, where a scope is a named permission that an app requests. It is described as "View all user roles" in the classic scopes reference that comes with the Zoom plugin in anthropics/knowledge-work-plugins. Its three associated APIs all read data:

- List roles
- List members in a role
- Get role information

The page can use List roles for the set of roles and List members in a role for the people in each. Creating, updating, deleting, assigning and unassigning roles are absent from this scope's list; those APIs appear under `role:write:admin` and `role:master`.